Contextual embeddings, the technique of attaching explanatory context to each chunk before embedding it, cut retrieval failures by about 30-40% across all k values, according to the Claude Cookbook contextual retrieval guide (September 13, 2024). Its codebase evaluation measured Pass@k, whether the correct result is among the first k retrieved, at 5, 10 and 20. The guide found the largest effect at Pass@5, which it took to suggest that contextualized chunks rank higher when relevant in addition to being retrieved more often.